Where should the prompt caching marker go when a Claude API request includes computer use or browser use? Placing it in the `configs` entry of an individual member won't work, because the API doesn't accept it there: all members of the toolset arrive as a single definition. To get a breakpoint positioned after that definition, attach `cache_control` to the toolset entry.